**We've been using one Claude Platform workspace for ages. If I attach our encryption key to it, everything in there moves under our key, correct?**

That isn't how it works: data already in the workspace stays under Anthropic's key after you attach a customer-managed encryption key (CMEK). For that reason, a new workspace is the ideal place to attach the key, since it has no earlier data to leave behind under Anthropic's key.

Whichever workspace you pick, it needs to be one that retains data. Choose it before making the Admin API call that attaches the key, because attaching a key on Claude Platform can't be undone.